**Message threads and cache breakpoints**

A message thread, in beta on the Claude Messages API, stores a conversation on the server for a short time, but that storage is not a prompt cache. Creating or continuing a thread caches nothing on the developer's behalf. Cache breakpoints, the markers that say which part of a prompt should be cached, are still the application's choice, exactly as they are for requests with no `thread` field. The caveat is that some prompt caching limits differ when a thread is in use.